A developer whose Claude Opus 5 answers run too long might try dropping from `high` to `low` and find the replies not reliably shorter. The fix is to state the desired length in the prompt, for example by asking for one paragraph. The setting that was lowered, `output_config.effort` in the Messages API, controls the volume of thinking on Claude Opus 5 and not the length of the text that the user sees.